# How Claude Sonnet 5.6 treats JSON schemas

Structured outputs and strict tool use (tools marked `strict: true`) both take a schema that describes the JSON the model should produce. Claude Sonnet 5.6 is stricter than earlier models about the vocabulary in that schema and more generous about its size.

On vocabulary, most keywords that aren't part of JSON Schema cause a 400 error, so they have to be removed. The keyword `nullable` needs a replacement to keep its meaning. Write an `anyOf` with two branches, one holding the original schema and the other holding `{"type": "null"}`. An optional string value becomes:

```json
{
  "anyOf": [
    { "type": "string" },
    { "type": "null" }
  ]
}
```

On size, the complexity limits are higher than on Claude 5.5 and earlier models. One request may carry 256 strict tools, where those models allowed 20. The limits on optional parameters and on union-type parameters don't apply to Claude Sonnet 5.6. The remaining JSON Schema limitations are still in force.

Timing matters for tool schemas. Rewriting one while a conversation is in progress counts as an edit to earlier turns, and edits to earlier turns return errors on Claude Sonnet 5.6. That is true even when the rewrite only strips an unsupported keyword.

Code written for Claude Sonnet 4.5 or Claude Haiku 4.5 may also pass its output schema in the old location. The deprecated `output_format` parameter gets a 400 error unless the request includes the `structured-outputs-2025-11-13` beta header. Its value now belongs in `output_config.format`, which the Ruby SDK spells `output_config.format_`, Java and PHP spell `outputConfig.format`, and C# and Go spell `OutputConfig.Format`.